A hobbyist named Tomas runs a server on a home computer and wants his AI assistant to be able to ask it what time it is. The function needs no input at all. Unsure how to describe "nothing," he added a dummy field called `unused` just to have something to list.

The dummy field can go. The Model Context Protocol (MCP) specification, version 2026-07-28, shows how to define a tool that takes no parameters. A tool is a function that a server exposes for a language model to invoke, and its `inputSchema` is the JSON Schema that describes its arguments. For a parameterless tool, the schema is an object that lists no properties and sets `additionalProperties` to `false`, which disallows extra properties:

```json
{
  "name": "get_current_time",
  "description": "Returns the current server time",
  "inputSchema": {
    "type": "object",
    "additionalProperties": false
  }
}
```

With this definition, the only valid arguments are an empty object.